**Q: What breaks going from Claude Mythos 5 to Claude Mythos 5.2?**

Four changes from the Claude Fable 5 to Claude Fable 5.2 migration apply unchanged to `claude-mythos-5-2`:

1. **Forced tool choice:** `tool_choice` of `any` or `tool` returns a 400 error.
2. **History edits:** changing earlier turns invalidates `thinking` blocks, so keep the history append-only if your code builds the `messages` array.
3. **Computer use:** `computer_20251124` returns a 400 error everywhere except Amazon Bedrock. Declare the `computer_toolset_20260801` toolset instead and update your agent loop.
4. **Advisor tool (beta):** a Claude Mythos 5.2 executor, the model running the request, needs `claude-mythos-5-2` or `claude-fable-5-2` as its advisor.

Confirm your organization's access to Claude Mythos 5.2 before you switch IDs.